To give one run of a Claude Code routine some context beyond its saved prompt, such as a git diff, a log line from a failure, or the body of an alert, a caller can include up to 65,536 characters in the HTTP request that fires it. The routine gets that content together with the prompt it already has. The place for it is the `text` string field in the body of the experimental routine fire endpoint. Neither the field nor the body is mandatory, and any field the endpoint does not recognize is ignored.